Terraform applies that worked last week can start failing although nobody touched the configuration. For a Slack channel or workspace in Claude Tag (a beta API for Claude Enterprise organizations only), ask whether an organization owner has since placed it on a restricted runner pool. Retrying won't help in that case, because every apply fails for as long as the configuration doesn't name the pool. Update the resource so that the pool's `ccpool_` ID is the value of `environment_id`.